Priya maintains an internal dashboard that shows who owns each automated identity her company uses with Claude. A teammate pasted her a single identifier from a deployment log and asked what it belonged to. She had one ID and wanted the record behind it.

The Claude API has an endpoint for exactly this, called Get Service Account. A service account is a named non-human identity inside an organization, and this endpoint retrieves one of them by its ID:

```
GET /v1/organizations/service_accounts/{service_account_id}
```

Priya replaces `{service_account_id}` with the ID from the log, which begins with `svac_`, and sends the request to `https://api.anthropic.com`. The response is a `ServiceAccount` object describing that one identity. Her request has to carry an OAuth access token with the `org:admin` scope, because this endpoint does not accept Admin API keys.